# How to create, change and delete an organization webhook endpoint in Go

Organization webhook endpoints are managed in the Anthropic Go SDK through `client.Beta.Organization.Webhooks`, a beta service rooted at /v1/organizations/webhooks. Its six methods are `New`, `Get`, `Update`, `List`, `Delete` and `RegenerateSigningSecret`. The steps below follow a single endpoint and assume an existing `client`, a `ctx`, and params values that you have already filled in.

**1. Create the endpoint.** Pass an `anthropic.BetaOrganizationWebhookNewParams` to `New`, which sends POST /v1/organizations/webhooks.

```go
created, err := client.Beta.Organization.Webhooks.New(ctx, newParams)
```

The value in `created` is a `*anthropic.BetaNewOrganizationWebhookEndpoint`. Later reads use a different type, so keep the variables separate.

**2. Read or change it.** `Get` sends GET and `Update` sends POST to /v1/organizations/webhooks/{webhook_endpoint_id}. Each takes the context, the `webhookEndpointID` string and its own params struct, and each returns `*anthropic.BetaOrganizationWebhookEndpoint`.

```go
current, err := client.Beta.Organization.Webhooks.Get(ctx, webhookEndpointID, getQuery)
updated, err := client.Beta.Organization.Webhooks.Update(ctx, webhookEndpointID, updateParams)
```

**3. Regenerate its signing secret.** A dedicated method does this. It takes an `anthropic.BetaOrganizationWebhookRegenerateSigningSecretParams` body and posts to /v1/organizations/webhooks/{webhook_endpoint_id}/regenerate_signing_secret.

```go
secret, err := client.Beta.Organization.Webhooks.RegenerateSigningSecret(ctx, webhookEndpointID, regenBody)
```

`secret` has the type `*anthropic.BetaOrganizationWebhookEndpointSigningSecret`.

**4. Delete it.** `Delete` sends DELETE to /v1/organizations/webhooks/{webhook_endpoint_id} and returns `*anthropic.BetaDeletedOrganizationWebhookEndpoint`.

```go
deleted, err := client.Beta.Organization.Webhooks.Delete(ctx, webhookEndpointID, deleteBody)
```

Every call above also returns an `error`, which should be checked before the result is used.